**I ran the commerce-agents deploy script for the shopping agent and all I got was JSON on my screen. No agent showed up. What did I miss?**

You missed the `--live` flag. In Anthropic's commerce-agents repository, `scripts/deploy_managed_agent.sh` resolves the Managed Agents manifest through `commerce_common.manifest` and posts it, but it is a dry run by default. Without the flag it only prints the `/v1/agents` body. To deploy for real, export your API key and the HTTPS address of your storefront MCP server, then add `--live`:

```bash
export ANTHROPIC_API_KEY=<API_KEY>
export STOREFRONT_MCP_URL=https://<YOUR_HOST>/mcp
scripts/deploy_managed_agent.sh shopping-agent/managed-agents/shopping-agent --live
```

The live run uploads the shopping agent's five skills, creates the agent on Managed Agents (beta), and prints the agent's id.